When setting up a shortcut to Claude for iOS, a user does not need to remember a different label for each location. Whether the goal is launching the app from the Lock Screen, from the Control Center, or with the Action button, the entry to scroll to and pick carries one name in all three cases: "Open Claude". These shortcuts work on iOS 18 and above.